**`BetaManagedAgentsBedrockSessionAgentUpdate`**

`BetaManagedAgentsBedrockSessionAgentUpdate` is the object for a mid-session agent configuration update in the beta Claude Managed Agents API for Amazon Bedrock. Only `tools` and `mcp_servers` can be updated through it. The update is a full replacement: whatever array is provided becomes the new value. To preserve existing entries, GET the session, modify the array, and POST it back.

```
GET  /anthropic/v1/sessions/{session_id}
POST /anthropic/v1/sessions/{session_id}
```